**Q: My text-only Claude calls already work, with `"content": "some string"`. What has to change in that message for Claude to see a diagram too?**

Only the shape of `content` changes. In the Claude API, images travel as content blocks, which are typed objects inside a message. Replace the plain string with a list that holds an image block and a text block, and keep calling the ordinary `client.messages.create` method in the Python SDK:

```python
response = client.messages.create(
    model="claude-opus-5-6",
    max_tokens=16000,
    messages=[{
        "role": "user",
        "content": [
            {"type": "image",
             "source": {"type": "url", "url": "https://example.com/image.png"}},
            {"type": "text", "text": "Explain this diagram"},
        ],
    }],
)
```

The image block's `source` object says where the picture comes from. It can be a URL, as above, or base64-encoded data. Your former string now lives in the `text` field of the text block.